**Q: What operations does the Claude API offer for managing who belongs to a workspace?**

The Claude API's beta organization reference has five Workspace Members endpoints, all under `/v1/organizations/workspaces/{workspace_id}/members`. They are List Workspace Members, Create Workspace Member, Get Workspace Member, Update Workspace Member and Delete Workspace Member.

```
GET    /v1/organizations/workspaces/{workspace_id}/members
POST   /v1/organizations/workspaces/{workspace_id}/members
GET    /v1/organizations/workspaces/{workspace_id}/members/{user_id}
POST   /v1/organizations/workspaces/{workspace_id}/members/{user_id}
DELETE /v1/organizations/workspaces/{workspace_id}/members/{user_id}
```

In that order, the lines are List, Create, Get, Update and Delete. List and Create use the shorter path, where `{workspace_id}` is the only placeholder. Get, Update and Delete act on one member, so their path adds `{user_id}` at the end.